Parallel rendering of segments 2..N in a QuickDesign video begins on one answer alone: "Looks good — render Segs 2..N". The user reaches that choice after approving the plan summary and seeing the URL of segment 1, the only segment rendered so far, posted in the chat. The same `AskUserQuestion` prompt also offers "Re-render Seg 1" and "Cancel the multi-segment plan". After approval, the remaining segments are generated with the audio extracted from the first. Claude takes this sequence from the QuickDesign CLI skill (`quickdesign`) in anthropics/claude-plugins-community.